**How do I wipe what the Claude Outlook add-in picked up about my writing?**

Open Settings in Claude for Outlook, go to Writing style, and select "Delete what Claude has learned about my writing". That one selection removes three things:

- The style guide, which Claude wrote from your recent sent mail so that drafts match your sentence length and formality.
- Claude's scratchpad.
- What Claude learned from your edits on the device you are using.

If you only want drafts to sound different, deletion isn't needed, since you can edit the guide in Settings or tell Claude in chat how drafts should read.